A marine biology lab writes its data scripts in Python, while the university's web team next door works in TypeScript. Postdoc Amara wants Claude to query the lab's sample catalog and asks which library the connector would be built on, and whether either language is an option.

Both are. The `build-mcp-server` skill of the MCP Server Dev plugin, listed in the Claude plugin marketplace, picks between two frameworks for an MCP (Model Context Protocol) server: the TypeScript SDK, or FastMCP for Python. Picking the framework is the fourth of the skill's five phases. It follows the use-case questions, the deployment model recommendation and the tool-design pattern, and it comes right before the project is scaffolded. Amara starts the process by asking "help me build an MCP server" with the plugin installed.